**Q: I hit Esc out of habit and it interrupts Claude in VS Code. If I disable that, does Esc stop working in the panel altogether?**

No, only the interrupt goes away. In the Claude Code VS Code extension, `claudeCode.escapeStopsClaude` lets `Esc` stop Claude in the middle of a turn. It defaults to `true` and requires extension v2.1.330 or later.

After you turn it off, click **Stop** when you want to halt Claude. The `Esc` key keeps its other jobs: it still closes menus, and it still declines permission requests and questions. A stray press while Claude is asking for approval will therefore decline the request even with the setting off.